**Get Service Account (Claude API)**

Get Service Account is one of the Claude API's beta organization endpoints, and its route is `GET /v1/organizations/service_accounts/{service_account_id}`. It retrieves a single service account, which is a named non-human identity in the caller's organization, selected by the ID placed at the end of the path. That ID has the form `svac_...`. The endpoint needs an OAuth access token that carries the `org:admin` scope, and it does not accept Admin API keys.